**"What your customer can see": reading that precedes an EFS connection**

What your customer can see is a topic that Enterprise Frontier Safeguards (EFS) on Claude Platform asks you to read up on before you connect a bucket that the customer holds. The task belongs to the organization that registers the bucket. It applies to Amazon S3 and Google Cloud Storage alike, and it comes first whether you connect through the Claude Console or the Admin API.